Nadia manages people across several teams at a family resource center. She circulated the full AI policy that Claude drafted, and frontline workers and fundraisers alike keep asking her which parts actually apply to them.

Different staff need different levels of detail, so Nadia can ask Claude to create condensed versions of the policy for specific roles. For the people running programs, she writes:

```
Create a one-page summary for program staff focused on beneficiary data protection
```

The fundraisers, who make up the development team, get their own version:

```
Draft guidelines for development team covering donor communications and prospect research.
```

These role-specific summaries make a Claude-drafted AI policy more actionable, because each team receives a condensed version focused on its own work. Nadia can repeat the pattern for other roles by naming the audience and the topics that matter to it.